Galina Antova is the co-founder and CEO of Kai, a cybersecurity company whose autonomous defense platform uses Claude as its analysis layer. Speaking about the company's outlook in Anthropic's customer case study, she compared the pace of model progress with Kai's early expectations. "Frontier model advances are accelerating what is possible faster than we anticipated when we started building," she said.